**Questions and answers: terminal work in the "Agents that remember" workshop**

These answers cover the preview `ant` CLI and the bootstrap script used in Anthropic's "Agents that remember" workshop on Managed Agents memory.

*How is a message delivered to a session?* The `ant beta:sessions:events send` command takes the session ID and an event written in JSON. The event's type is `user.message`, and its `content` is a list holding a text block:

```bash
ant beta:sessions:events send --session-id <id> \
  --event '{"type":"user.message","content":[{"type":"text","text":"..."}]}'
```

*How can the agent's replies be watched?* The stream command live-tails a session's responses as an SSE stream of events. The workshop runs it in a second terminal and sends messages from the first:

```bash
ant beta:sessions:events stream --session-id <id> --max-items -1 --format pretty
```

*Where does the `ant` tool come from?* The workshop's `scripts/bootstrap.sh` downloads it to `./ant`, and sourcing `.bootstrap-vars` afterwards sets PATH along with AGENT, ENV and HIST1/2/3.

*What happens when the bootstrap script is run a second time?* It is idempotent. If `./ant` exists, the CLI is not downloaded again, and the agent and environment are matched by name and reused. History sessions are the exception, since new ones are added.

*What if the script fails?* The underlying commands are all in `scripts/bootstrap.sh`, and they can be run individually, one after another.